**Our results on the Claude API are good, just pricey. I assumed the only way down was a smaller model. Is that right?**

No. Claude Platform has a setting called effort, which trades intelligence for latency and cost inside a single model. You choose the effort level per request, so you can spend less while staying on the model you already use. When cost is too high and quality is fine, Anthropic suggests trying lower effort on your current model.

Effort is a tradeoff, so expect some loss of quality. On Anthropic's internal benchmark of 134 repository coding tasks, run on Claude Managed Agents, Claude Opus 5.5 at `medium` (its default) passed 72.1% of attempts at $4.78 USD per attempt. At `low`, Claude Opus 5.5 passed 63.0% at $1.84 USD.